# Code Review: An MCP Client Cache Helper in TypeScript

The change under review adds caching to a Model Context Protocol (MCP) client, following SEP-2549 (created 2026-04-09, Final; the current MCP specification is authoritative for later changes). That proposal defines a standalone interface that extends `Result` and owns both caching fields:

```typescript
export interface CacheableResult extends Result {
  ttlMs: number & { readonly minimum: 0 };
  cacheScope: "public" | "private";
}
```

The submitted helpers:

```typescript
function isFresh(result: CacheableResult, receivedAt: number): boolean {
  if (result.ttlMs === 0) return true;
  return Date.now() < receivedAt + result.ttlMs * 1000;
}

function scopeOf(result: CacheableResult) {
  return result.cacheScope ?? "private";
}
```

**Comment 1: wrong unit.** `ttlMs` is the server's hint of how long the client MAY cache the response before re-fetching. Its semantics are analogous to HTTP `Cache-Control` `max-age`, but the value is already in milliseconds. Multiplying by 1000 keeps entries a thousand times too long.

**Comment 2: zero is inverted.** Zero is the minimum value, and it does not mean "never expires". A result with `ttlMs` of 0 SHOULD be considered immediately stale, and the client MAY re-fetch whenever it needs the result. A positive value means the client SHOULD treat the result as fresh for that many milliseconds, counted from receipt of the response.

**Comment 3: wrong default.** `cacheScope` controls who may cache a response, much like `Cache-Control: public` versus `private`. When the field is absent, SEP-2549 makes it `"public"`, which lets shared caches serve the response to any user. The helper should report that default.

The corrected version:

```typescript
function isFresh(result: CacheableResult, receivedAt: number): boolean {
  return Date.now() < receivedAt + result.ttlMs;
}

function scopeOf(result: CacheableResult) {
  return result.cacheScope ?? "public";
}
```

With `ttlMs` at 0, the comparison is false from the moment of receipt, so no special case is needed.